The Mythos family is the only point where the model lists for async tools in Claude Managed Agents differ by platform. Claude Mythos 5.2, Claude Mythos 5.1, and Claude Mythos 5 are listed for the Claude API and for Claude Models on Google Cloud (Anthropic managed). They are absent from the list for Claude Platform on AWS. Async tools, which let an agent continue while its tool calls run, are in beta on all three platforms.